Within one Claude Tag Bundle, a new credential can't duplicate both the host list and the path list of an existing one. Those lists are `allowed_hosts` (where the secret is sent) and `path_prefixes` (the starts of the paths it covers). When both match another credential in that Bundle, the beta Create Bundle Credential endpoint responds with status 409 and sets `error.details.error_code` to `credential_already_exists`.